Path scoping is an option for Claude Code skills, the packaged instructions Claude loads on demand for particular tasks. A skill scoped to specific paths activates only in the relevant part of the codebase. Anthropic's May 14, 2026 article on large codebases illustrates this with a team that owns a payments service: by binding its deployment skill to that directory, the team ensures the skill never auto-loads for someone working elsewhere in the monorepo.